**Q: Can we stage our advisor tool upgrade? Executor to Claude Fable 5.2 this sprint, and the Claude Mythos 5.1 advisor next sprint?**

That order fails. In the advisor tool (beta), the advisor must be at least as capable as the executor. A Claude Fable 5.2 or Claude Mythos 5.2 executor accepts only those two models as its advisor, so leaving Claude Mythos 5.1 or Claude Fable 5.1 in place returns a 400 `invalid_request_error`.

When the executor moves, set `model` in the advisor tool definition to `claude-fable-5-2` or `claude-mythos-5-2` in the same change. Apply it to new conversations: it edits `tools`, and sending earlier thinking blocks back after such an edit fails the API's prefix check with a 400 error by default.